**Q: I found a skill called `/policy-redraft` in Anthropic's claude-for-legal repository. What does it actually produce?**

It produces a proposed, marked-up redraft of a policy. The skill belongs to the regulatory-legal (Regulatory Counsel) plugin in the GitHub repository anthropics/claude-for-legal, a plugin that watches regulatory feeds, diffs new regulations against your policy library and surfaces gaps. Once `/regulatory-legal:gaps` or `/regulatory-legal:policy-diff` has found a gap, `/policy-redraft` drafts the policy changes that would close it. The result is a first draft for internal review. The skill's own description says it is "not for direct application to approved policy documents."